`cowork_metrics.file_edit_count` is returned by List User Activity (`GET /v1/organizations/analytics/users`), a Claude API analytics endpoint for Claude Enterprise organizations that requires the `read:analytics` scope on the API key. The field gives the number of successful file-edit tool calls in Cowork sessions, covering four tools: Edit, MultiEdit, Write and NotebookEdit. While the file-edit metrics are not enabled for the organization, its value is null, never 0.